**Q: I'm new to Zoom video in Flutter. What style of API does the Zoom Video SDK wrapper give me?**

The Flutter wrapper for the Zoom Video SDK exposes helper-centric APIs and event constants. That description comes from the SDK Architecture Pattern page in the video-sdk skill of the partner-built Zoom plugin, which lives in Anthropic's knowledge-work-plugins GitHub repository. "Helper-centric" refers to the domain helpers, one of the wrapper's layers, which cover areas such as audio, video and chat. The event constants are the `EventType` constants, which belong to the wrapper's event channel together with `ZoomVideoSdkEventListener`. In the pattern that the page lays out, an app calls an async method on a helper or session object and then processes the event callback.